**I've just started using the employment-legal plugin from Anthropic's claude-for-legal repo. A colleague told me the options at the bottom of an offer review are a fixed menu of five that never changes. Is she right?**

She has the number right but not the rest. The next-steps decision tree that closes the `/hiring-review` skill, a list of possible follow-up actions, has five default branches:

- draft the X
- escalate
- get more facts
- watch and wait
- something else

Those branches are not fixed. The skill describes them as "a starting point, not a lock-in" and tells Claude to customize the options to what the review just produced. A review that ends in "Changes needed" can therefore offer different options from one that ends in "Escalate". Whatever the tailored branches are, the lawyer picks among them.